A reading list tracker or a gift ideas app can share the look of a tool that Claude built earlier, such as a bucket list builder. The person has already settled the feel they want, so the style does not need to be defined again. Reusing it takes a request to Claude along the lines of "Make me a gift ideas app with this exact visual style" or "Use this same design system for a reading list tracker".